**Ported our refusal logging from Python to PHP and `stop_details.category` doesn't resolve. Also, is logging the only way to debug Claude refusals?**

The spelling depends on the SDK language. Java and PHP use `stopDetails.category`, while C# and Go use `StopDetails.Category`. Whichever form applies, record the category together with `model` for each refusal, meaning each request that the Claude API declined. Those two values show you which prompts and which models produce refusals.

Logging isn't your only tool. With API tracing, a request's span has both the refusal category and the model that served the request, so you can read the same information from traces.